**Q: Our connector asks users to pick a region before it connects. Can we still offer Claude as a sign-in option?**

Not with that picker in place. To offer signing in with Claude (beta), a connector must show no form in Claude before it connects, and a region picker is such a form.

That rule is one part of the listing requirement. The connector needs a published, Verified listing in the Connectors Directory, and Anthropic decides which listings are Verified. The connector also has to meet these conditions:

* It is remote.
* It has one server address.
* Its **Authentication requirement** is set to **Always required**.

A listing that is unpublished or not Verified doesn't qualify, and neither does a connector with more than one server address or another authentication setting.